**Keeping Claude's file commands inside safe bounds**

Each path that Claude sends in a file command is acted on by your application, against your local filesystem. That access is why the implementation has to protect itself in three ways. Check paths so that directory traversal is blocked, verify permissions, and deal with errors gracefully. These checks make up part of the security step in implementing the Claude API's text editor tool, and they belong in the developer's code.